**True or false: the Claude Enterprise Analytics API**

This API gives Claude Enterprise organizations engagement, adoption, and cost data. Decide on each statement before reading the answer.

**1. An amount of `"41280.000000"` is a bill for more than forty thousand dollars.**
False. Amounts are decimal strings in cents, so this one is $412.80 USD. Parse it as a decimal, divide by 100, and keep binary floating point away from values that might exceed several million dollars.

**2. A second API key doubles the request allowance.**
False. The default of 60 requests per minute covers the whole organization and all endpoints in the API. The Anthropic account team handles discussions about changing it.

**3. Claude Code activity through Amazon Bedrock shows up with reduced detail.**
False. It is not returned. Reduced detail describes a different limitation: with customer-managed encryption keys (CMEK), some Claude Code and Cowork details are left out. A third limitation is that several connector counts miss use in Cowork cloud sessions.

**4. Under CMEK, two runs of the same skill can be counted differently.**
True. A run that Claude starts without a slash command is counted. A run that the user starts in Claude Code or Cowork by typing something like `/skill-name` is not. Skill usage and the Cowork skill counts in user activity are therefore unsuitable for gauging use of either product under CMEK.

**5. `distinct_session_connector_used_count` is complete for recent dates.**
False. This connector usage field can leave out many Cowork cloud sessions, which run in Anthropic-managed environments, whatever the date. That is so in `cowork_metrics` and in `chat_cowork_unified_metrics.sessions`.